**After a 503 from the Claude Tag API, how do I tell whether my write landed?**

The `503` response won't tell you, but what follows often will. In this beta API for Claude Enterprise organizations:

- **Channel setup:** The response has no error code, and the channel might already be set up.
- **Adding a credential or domain entry to a Claude Tag Bundle:** If the first attempt was stored, resending returns `credential_already_exists` or `domain_already_exists`.
- **`DELETE`:** A `404` on the resend means the resource is already gone. For a credential, first make sure its ID didn't change, since replacing its secret in claude.ai gives it a new ID. List the Bundle's credentials and look for the same name and hosts.

Keep the number of retries limited.